**Worked Example: A Team Reviews a Draft in Typefully with Claude**

Suppose a two-person marketing team has connected Typefully, a social media scheduler, to Claude. They have just finished a planning meeting and want to share its main point publicly.

One marketer gives Claude the meeting transcript and asks for a thread for X (Twitter) and a post for LinkedIn. Meeting transcripts are one of four kinds of input, along with ideas, docs, and voice notes, that the Typefully listing on Claude's marketplace says can be turned into drafts. Claude can also be asked to cross-post the drafted tweets, threads, and posts on each platform.

The drafts arrive in Typefully. According to the listing, each one comes with a realistic preview showing exactly how it will look once live, so the second marketer can judge the result before publication. She leaves a comment asking for a shorter opening line.

The first marketer then asks Claude to reply to that comment and, after the line is fixed, to resolve it. Adding, replying to, and resolving comments on drafts are the three collaboration actions the integration supports. Six of its tools concern comments and threads: `create_comment`, `list_comments`, `delete_comment`, `comments_add_comment_to_thread`, `comments_resolve_thread`, and `delete_thread`.

With the review complete, the team wants the posts out now. The listing states that nothing goes live immediately without the user's explicit confirmation, so the first marketer confirms publication as the last step.